For an Anthropic Go SDK call to show up beneath one of your own OpenTelemetry spans, the SDK must receive the context that came back when you started that span. Open the span, defer its end, and hand the resulting `ctx` to the call. That context is the first return value of `Start` on a tracer obtained from `otel.Tracer`.

```go
ctx, span := otel.Tracer("my-service").Start(ctx, "summarize_issues")
defer span.End()
// pass this ctx to the SDK call
```